# Splitting a saving into its causes: smaller prompts versus price tier on Claude Haiku 5.5

Claude Haiku 5.5 charges long context prices for prompts over 100,000 tokens. Lowering the trigger for compaction at a token threshold, which summarizes a Messages API conversation once the prompt reaches a set size, can therefore save money in two ways: prompts get shorter, and prompts stay in the lower price tier. Anthropic's October 21, 2026 test, on 45-request sessions of filler text, lets you separate the two.

All figures are per request, averaged from the request after the first compaction through the last compaction.

- Default trigger of 150,000 tokens, as billed: $0.00605 USD
- Default trigger, recalculated with every prompt at the prices for prompts up to 100,000 tokens: $0.00206 USD
- Trigger of 90,000 tokens: $0.00181 USD
- Trigger of 50,000 tokens, the lowest allowed: $0.00166 USD

**Total saving from 150,000 to 90,000:** $0.00605 − $0.00181 = $0.00424 USD, about 70%.

**Part due to the price tier:** $0.00605 − $0.00206 = $0.00399 USD.

**Part due to shorter prompts:** $0.00206 − $0.00181 = $0.00025 USD. Without the higher tier, a 90,000-token trigger would save only 12%.

The tier dominates because of where the default trigger sits. A compaction's summary and its reply are priced separately, each by the size of its own prompt. Under the default, all 3 summaries in each session and 15 of the 45 replies had prompts over 100,000 tokens.

The same arithmetic explains why the last step is small. With the 90,000-token trigger no prompt passed 100,000 tokens, so dropping to 50,000 had no tier crossing left to remove, and it saved $0.00015 USD per request.